# How a row is built in the Usage and Cost Analytics API

The Usage and Cost Analytics API is a beta feature of Claude Platform that reports historical token usage and cost for an organization. It has two endpoints, `GET /v1/organizations/analytics/usage` and `GET /v1/organizations/analytics/cost`, and both return rows of the same design.

A row has three parts. The fields `starting_at` and `ending_at` state the period it covers. The `group` object holds every dimension, where a dimension is an attribute you can break results down by, such as `model` or `workspace_id`. The metrics sit in `usage` on the usage endpoint and in `cost` on the cost endpoint.

Because `group` always lists every dimension, most of its fields are usually empty. A dimension stays `null` until you name it in `group_by[]`, which accepts at most five dimensions. Naming a dimension doesn't guarantee a value: a row that has nothing to report for it still shows `null`. Code execution usage, for instance, has a `null` `model` even when you group by `model`.

The grouping also decides what a row means. Each row stands for one combination of the grouped dimensions, so grouping by `model` and `workspace_id` gives a row per model and workspace pair. At the other extreme, a request that sends neither `group_by[]` nor `time_bucket_width` gets back exactly one row, the total for the entire date range.

Rows arrive ranked. The metric named in `order_by` sorts them over the full range with the largest first, and `order=asc` flips that so the smallest lead. On the usage endpoint the default metric is `total_tokens`, and on the cost endpoint it is `amount`.